A request that validates an MCP OAuth credential in a Managed Agents vault can state an API version, list beta names and give a workspace ID, all through headers that the endpoint marks optional. The version goes in `anthropic-version` as a string, the betas go in `anthropic-beta` as an array, and the workspace ID goes in `anthropic-workspace-id` as a string. These three make up the header list of `mcp_oauth_validate`, the Claude API beta endpoint that live-probes a vault credential against its configured MCP server.